**What's the minimum I have to provide to describe a prompt my MCP server offers?**

Just a `name` string. The Model Context Protocol (MCP) specification 2026-07-28 uses the `Prompt` type for a prompt or prompt template that a server offers, and every other field is optional: `title`; `description`, which says what the prompt provides; `arguments`, an array of `PromptArgument` values for templating the prompt; `icons`, an array of `Icon`; and `_meta`, a `MetaObject`.

```ts
interface Prompt {
  icons?: Icon[];
  name: string;
  title?: string;
  description?: string;
  arguments?: PromptArgument[];
  _meta?: MetaObject;
}
```

Objects of this shape fill the `prompts` array that the server returns for `prompts/list`.